Visual feedback, in Anthropic's September 2025 Claude Agent SDK article, means giving a model screenshots or renders of what an agent produced. Anthropic says it can be helpful when the agent handles visual tasks like UI generation or testing. For example, an email with HTML formatting could be screenshotted and provided back to the model, which would check whether the visual output matches what was requested and refine it iteratively.